**Q: My strategy seems to do well in some stretches and badly in others. Can TextToQuant help me work out when it actually performs, and whether a tweaked version is better?**

It has features for both. The TextToQuant plugin, listed in the Claude marketplace, describes the first as seeing "where the edge lives": it breaks a strategy's performance down by market regime and by indicator context. For the second, it can compare strategy variants side by side. If you want to go beyond a single asset, the listing says the plugin can also build shared-capital multi-asset portfolios from Claude.